Hardcoding `He says` into a video prompt is a real bug when the reference image shows a woman, and a user-supplied image might be male, female, neutral or even non-human. A filename does not settle it either: "alex_intro.png" might be male or female, and guessing from a first name is ruled out. For these reasons the QuickDesign skill directs Claude to default to `The person says: "..."`, reserving `She says: "..."` and `He says: "..."` for cases where the image itself or the user's brief leaves no ambiguity about gender.